**What would block it? Five attempts against EFS retained data**

To test your understanding of the S3 setup for Enterprise Frontier Safeguards (EFS), imagine attempts on a customer-held bucket and find what stops each one. The five roles for retained data are named `anthropic-efs-<role_digest>-<purpose>`, where `role_digest` is 20 characters particular to the bucket. Every folder below also stands for its counterpart under `safeguards-data/`.

1. *A caller knows the external ID and tries to assume `read`.* The `sts:ExternalId` is one of four joint conditions. The caller must also be in Anthropic's AWS organization (`aws:PrincipalOrgID`), match `anthropic-storage-broker-*` in Anthropic's account (`aws:PrincipalArn`), and set an `sts:SourceIdentity` listed for the role. A second statement permits `sts:SetSourceIdentity` under those three conditions alone.
2. *A look-alike `anthropic-efs-*` role from another account, or one under a path, calls the bucket.* `OnlyThisStacksAnthropicRoles` and `NoAnthropicRoleUnderAPath` deny it `s3:*`. Your own roles are caught the same way, so leave that prefix out of their names and paths.
3. *An `ingest` session downloads an object.* Policy `anthropic-ingest` covers only `s3:PutObject`, `s3:AbortMultipartUpload` and `s3:ListMultipartUploadParts` on `slab/` and `media/`, plus `kms:GenerateDataKey` and `kms:Decrypt`.
4. *A `read` session writes.* Policy `anthropic-read` has `s3:GetObject`, `s3:GetObjectVersion` and prefix-limited `s3:ListBucket` and `s3:ListBucketVersions` for `slab/`, `media/` and `slab-manifest/`, with only `kms:Decrypt`.
5. *A `maintenance` session erases a version.* In those three folders, `anthropic-maintenance` can get, put, soft-delete (`s3:DeleteObject`) and abort or list parts of multipart uploads, but it lacks `s3:DeleteObjectVersion` and `s3:ListBucketVersions`. It also reads the bucket configuration and holds `s3:ListBucketMultipartUploads`, unused by Anthropic when the file was written and granted to spare a later update.

In all three policies, KMS actions work only on the bucket's key and only through S3 (`kms:ViaService`).